**Q: MCP interceptors: one kind or several?**

Two kinds are planned. The charter of the MCP Interceptors Working Group, dated 2026-04-21 in its initial version, describes interceptors as a new Model Context Protocol (MCP) primitive made up of validators and mutators. A validator inspects a context operation, such as a tool call, and returns a pass/fail decision. A mutator transforms the context payload. If you need a yes-or-no check, you are thinking of a validator; if you need the content itself changed, you are thinking of a mutator. Keep in mind that this was a plan at that date: the charter listed the proposal, SEP-1763, as a Draft.